**Checking whether your SDK still sends the Files beta header**

To find out whether beta file calls in your Anthropic SDK still attach `files-api-2025-04-14`, compare the installed version with the cutoff for your language. The header is gone from Ruby 1.67.0, Go 1.68.0, Java 2.59.0, C# 12.44.0, PHP 0.45.0, TypeScript 0.122.0 and Python 1.2.0 onward. Rust has never sent it, because the change dates from 0.1.0, its first release. At or above the cutoff, the Files API beta namespace gives back the stable namespace's shapes under `Beta`-prefixed type names.